`permission_mode="bypassPermissions"` combined with an enabled `allowUnsandboxedCommands` sandbox option is a risky pairing in the Python Agent SDK. With both in place, the model can execute commands outside the sandbox on its own, with no approval prompts. The exception is the set of actions that no permission mode auto-approves. In effect, the model can escape sandbox isolation silently.

```python
# Risky: lets the model leave the sandbox without approval prompts
options = ClaudeAgentOptions(
    sandbox={"enabled": True, "allowUnsandboxedCommands": True},
    permission_mode="bypassPermissions",
)
```